"Claude stats" is the whole title of the card assigned to Lucía, who works on a telescope-control app for amateur astronomers. Asking around, she learns that the engineering manager means lines written and tools accepted in Claude Code, while the founder means the company's token consumption and bill.

These requests map to two separate APIs. To track code changes and tool usage in Claude Code, Lucía chooses the Claude Code Analytics API, which reports daily metrics for each user in organizations that use the Claude Platform. It authenticates with a Console Admin API key (`sk-ant-admin01-...`), created by an organization admin on the Admin keys page in the Claude Console.

To track the organization's token usage and costs, she chooses the Usage and Cost Analytics API, which serves both Claude Console and Claude Enterprise organizations. Splitting the card in two gives each person the figures they asked for.